**Worked Example: Scoring Ownership & Accountability**

The job-post-builder skill in Anthropic's small-business plugin has an interview guide reference that names six typical competency areas, to be adapted to the role: communication and stakeholder management, problem-solving and analytical thinking, ownership and accountability, collaboration and influence, domain/technical skills, and adaptability and learning. This example follows ownership and accountability from question to score.

**Writing the anchors.** The reference says to write behavioral anchors for each competency, meaning descriptions of what a 1, a 3 and a 5 look like. Anchors give interviewers a shared frame of reference, prevent grade inflation, and keep them from just using their gut. Its own anchors for Ownership & Accountability run as follows:

- **5:** proactively identified a problem no one asked them to solve, drove it to resolution, and documented learnings for the team.
- **3:** followed through on assigned work reliably and flagged risks early, but didn't typically expand scope independently.
- **1:** waited for direction, and gave examples that were vague about personal contribution versus the team's.

**Asking.** An interviewer opens with one of the suggested stems: "Tell me about a time you...", "Describe a moment when you had to..." or "Walk me through how you...". Suppose the candidate describes a project entirely in terms of what "we" did. The probe "Who else was involved and what was your specific role?" fits that answer. The other suggested probes are "What was the outcome?", "What would you do differently?" and "What was the hardest part?"

**Scoring.** An answer that stays vague about the candidate's own part and shows them waiting for direction matches the anchor for 1. If the candidate instead shows dependable delivery of assigned tasks and early risk warnings, the answer matches 3. Evidence of finding an unassigned problem, resolving it and documenting the learnings matches 5.